**Smaller first pushes from a stale clone**

Pushing a new branch for the first time from a stale clone could upload the whole tree. With git push negotiation enabled, that push sends just the new commits. Since version 2.1.257, Claude Code turns push negotiation on as part of the self-hosted runner's git setup, which is done with the `--configure-git` option of `claude self-hosted-runner`.